**How many questions will Claude ask a teacher before it starts a lesson plan with Anthropic's lesson-planning skill?**

At most two clarifying questions. The k12-lesson-plan-creation skill, published in the anthropics/k12-teacher-skills GitHub repository, covers this in Step 1 (Clarify). Claude is told to begin by reading the reference file for the lesson's subject, whether math, ELA, science or social studies, because its clarify section sets the priorities and defaults. Which questions get asked depends on that file's priority ranking. For anything that doesn't make the cut, Claude applies the subject file's defaults silently and does not ask the teacher about it.